A data analyst named Rosa spends an hour in Claude Code agreeing on a careful plan for cleaning survey data, then another two hours chasing a messy encoding bug. She would like to condense the bug hunt while leaving the planning discussion alone. Until now her workaround has been to paste the plan into a fresh session.

The "Summarize from here" option fits her need. Claude Code 2.1.32 (February 5, 2026) added it to the message selector, the interface for picking a message in the conversation. Its purpose is partial conversation summarization: condensing only a portion of the conversation instead of all of it.

Rosa opens the message selector, picks the message where the debugging began, and chooses "Summarize from here." She needs version 2.1.32 or later, which `claude --version` will show.